# Decision guide: which connector grant answers your question?

A role's connector access appears in the Claude API's List RBAC Role Permissions results (beta API reference; the RBAC Roles API is limited to Claude Enterprise organizations). Every row has a `resource`, a tagged union whose `type` gives the kind of resource and decides which identifier fields appear. Of the five kinds, `organization` concerns the organization itself, and the other four concern connectors: `connector_tool`, `connector_scope`, `connector` and `all_connectors`.

| Resource `type` | Actions the grant can carry |
|---|---|
| `connector_tool` | `use`, `always_allow` |
| `connector_scope` | `grant` |
| `connector` | `use`, `always_allow`, `grant`, `interactive`, `managed` |
| `all_connectors` | `use`, `always_allow`, `grant`, `interactive`, `managed` |

**Asking about tool access?** The tool-access actions are `use` and `always_allow`. They are the only actions on `connector_tool` rows, and they can also appear on `connector` and `all_connectors` rows.

**Asking about OAuth scopes?** The scope action is `grant`. On a `connector_scope` row, it means that the role may receive the named OAuth scope when tokens are minted for the connector. The `connector` and `all_connectors` kinds can carry `grant` too.

**Asking about authentication methods?** Search for `interactive` or `managed`, the authentication-method actions, among `connector` and `all_connectors` rows.

**Asking about one particular connector?** A `"connector"` resource names its target in `connector_id`. An `"all_connectors"` resource has nothing but `type`, so a filter that matches on `connector_id` skips it and must handle it separately. Rows of type `"organization"` carry `organization_id`, a UUID, instead of a connector ID.